**Q: What kinds of pages trip up the example driver in the Browser Toolset Quickstart, and what would I see when it happens?**

Three page behaviors go unhandled by the example driver in the Browser Toolset Quickstart (anthropics/claude-quickstarts):

- A page may stop answering, which includes one that opens an alert, confirm or prompt dialog. Every later call, `navigate` included, then fails after 60 seconds.
- A page may replace itself by script before its document is parsed. `navigate` waits for a document that never arrives and gives up after 30 seconds.
- A click or a page script may start a navigation. The next read can fail once or read the old page, and the model reads again or waits.